**I'm parsing Claude Enterprise logs. How do I detect a mobile app restriction being added to or removed from a custom role, and tell which option it was?**

Role restriction changes on Enterprise plans use the role permission events. The audit logs record `org_role_permission_added` or `org_role_permission_removed`. The Compliance API records `rbac_role_permission_added` or `rbac_role_permission_removed`.

In both places, the event's action field shows the restriction. Block unmanaged apps appears as `taint_public_mobile_apps_blocked`. Block all mobile apps appears as both `taint_public_mobile_apps_blocked` and `taint_managed_mobile_apps_blocked`, so the second value is what distinguishes the stricter option.